**Q: Pull Claude token counts and spend programmatically. Which API? We have both a Console org and an Enterprise org.**

Use the Usage and Cost Analytics API. It reports token usage and cost, and it works for both kinds of Claude organization: a Claude Console organization (for building with the Claude API) and a Claude Enterprise organization (for using Claude apps such as claude.ai). The same API therefore answers the token and spend question for each of your two organizations.

Get the credential before writing the report, since programs manage either organization type with an Admin API key or token. For a manual check on the Console side, the Claude Console's Usage page and Cost page show what the organization uses and spends.